Reaching a quote whose cost basis is visible takes several stages: reading a customer's inquiry and drawings, testing them against what the plant can build, drafting questions back, making a provisional bid/no-bid call, and pulling cost history, routings and closed-job actuals. After that come an internal estimating model, built in Autodesk Fusion where it is connected, and machine hours per operation, each labelled with its basis. In the Claude for Manufacturing plugin, the skill that runs all of these stages end to end is `rfq-to-quote`.